Anthropic's 2026 State of AI Agents Report found that 42% of organizations trusted AI coding agents to lead development, with humans in the loop to review code and set strategy. The figure was 47% for enterprises and 39% for both mid-market companies and startups and SMBs. The report describes this as signaling a meaningful shift in how engineering teams are structured and how code gets written.